What does a given Claude model support? Since March 18, 2026, code can ask the Claude API that question directly. A request for one model looks like this:

```
GET /v1/models/{model_id}
```

The response includes a `capabilities` object along with `max_input_tokens` and `max_tokens`. `GET /v1/models` began returning the same three fields on that date. Both endpoints belong to the Models API.